# Spot the bug: three PHP request options after the upgrade

Each fragment below worked on the older Anthropic PHP SDK and misbehaves on the release for Claude API version `2026-10-21`, which sends the client's API key as `Authorization: Bearer <key>`.

**Fragment A**, meant to use a second key for one request:

```php
'extraHeaders' => ['X-Api-Key' => $otherKey]
```

*Bug:* the client's key is no longer replaced, so both keys go out. Python, TypeScript, and Go behave the same way when `X-Api-Key` is overridden on a request. *Fix:*

```php
'extraHeaders' => ['Authorization' => "Bearer {$otherKey}"]
```

The counterparts in other languages are:

- Go: `option.WithAPIKey(otherKey)`
- Python: `extra_headers={"Authorization": f"Bearer {other_key}"}`
- TypeScript: ``headers: { Authorization: `Bearer ${otherKey}` }`` in the request's options
- Ruby: `"authorization"` set to `"Bearer #{other_key}"` in `extra_headers:`, not `"x-api-key"`

**Fragment B**, meant to send one request with no credential:

```php
'extraHeaders' => ['X-Api-Key' => null]
```

*Bug:* the key still leaves, because it lives in another header now. *Fix:* set `Authorization` to `null`. The same failure hits `extra_headers={"X-Api-Key": omit}` in Python, `option.WithHeaderDel("X-Api-Key")` in Go, and `extra_headers: {"x-api-key" => nil}` in Ruby. All of them should name `Authorization` instead, written `"authorization"` in Ruby.

**Fragment C** is Fragment B applied to the whole PHP client rather than to one request. *Fix:* remove `Authorization` in a middleware.

One warning covers B and C. If the request is still supposed to carry an authentication token, removing `Authorization` removes that token, so the removal code should be deleted rather than retargeted.